**Other applications feel this change too**

Several applications may share the organization that your self-hosted Claude Managed Agents server's Developer API key belongs to. All of them are affected if URL loading is disabled for the server's benefit, because the control applies to each application in the organization. Weigh that before asking an organization admin to act. The admin makes the change in the Claude Console, in that same organization, with the setting that turns off images and PDFs by URL.